`tags[claude_project][cost_code][]=CC-4410` restricts a Usage and Cost Analytics API report to usage whose project tag `cost_code` has the value `CC-4410`. The filter is part of the beta with the header `analytics-usage-cost-2026-08-24`. Its key and value are both part of the URL, which means they can show up in request logs. A request avoids exposing the value by grouping by the tag, within the limits on grouping, and using that value's rows. The tag's key remains in the URL with that approach.